Thirty days is the data retention period that comes with using Claude Fable 5.2. An organization operating under legacy zero data retention (Legacy ZDR) therefore can't call `claude-fable-5-2` under that arrangement unless Anthropic gives express authorization. On Claude Platform, this rule is a model-specific data retention requirement, meaning that it is attached to the model being used.